According to its Claude marketplace listing, the "What If the Detective Built This" plugin examines every party that could cause a problem or hide it. Each such party is checked against a record that it does not control. The listing makes clear that the user's side is not exempt: the user's own monitors, dashboards and vendors are included among the parties checked.